A question such as "What did the software engineering dept do last year?" has to be converted to numbers before a vector store can be searched with it. Claude Academy's course "Building with the Claude API" performs that conversion as the fourth step of its Python RAG (retrieval-augmented generation) example. No new function is involved: the question goes to the helper already used for the chunks, `generate_embedding`.

```python
user_embedding = generate_embedding("What did the software engineering dept do last year?")
```